User profile credentials on Claude Platform come in two kinds, both from the organization that serves your end customers. A user profile is the record that attributes API traffic to one end customer.

- **Creating and managing profiles:** an access token with the `workspace:developer` scope, for example from Workload Identity Federation. The credential also needs the developer role or higher. An Admin API key isn't needed.
- **Sending profile IDs on requests:** any credential that can call the Messages API.